**Can one checklist cover both kinds of Admin API key?**

*Asked:* Our rotation checklist was written for a Claude Console organization. A sister team on Claude Enterprise wants to borrow it. How much must they rewrite?

*Answered:* Just two lines. An Admin API key, which lets a program manage an organization, is replaced in the same three steps whether it's a Console or an Enterprise key: create a new key, switch the program to it and check that calls succeed, delete the old key. The two lines that change are these:

- **Creation:** follow the steps for that kind of organization. The Enterprise team creates its key in claude.ai and selects scopes; a key that reads other organizations too falls under Centralized Management.
- **Deletion:** Console keys go at https://platform.claude.com/keys/admin-keys, Enterprise keys at https://claude.ai/admin-settings/api-access.